**Q: I've got a pile of rules for my shopping agent and no idea which go in the system prompt. Does the commerce-builder plugin have an opinion?**

Its commerce-architecture skill sorts rules into three layers by when they apply:

- **While one call's arguments are filled in:** that tool's description, built by `build_tools` in each role's `tools/registry.py`.
- **On most turns** (cart and checkout, the staged-write contract, presentation grammar, tool order, trust rules): the static prompt, built by `build_static_system` in each role's `prompt.py`.
- **On the minority of requests that need a multi-step procedure:** a skill loaded on demand, under `shopping-agent/skills/` or `merchant-agent/skills/`.

A rule that the core journey needs on most conversations moves a layer down. The skill also warns against putting a most-turns rule in a skill or a one-tool rule in the prompt.